Which service account gets a token when an external OIDC identity satisfies a federation rule? The response of the Claude API's beta Update Federation Rule call gives both its `service_account_name` and its `service_account_id`, shown in the example as `svac_01SDCCSbTxrXDpWc1phhtcfK`, next to `"type": "service_account"`. All three fields belong to the `target` object. An update that sets `target` replaces it entirely, and a service account that does not exist in the organization is rejected with a 400 error. The request, `POST /v1/organizations/federation_rules/{federation_rule_id}`, needs an OAuth access token scoped `org:admin`; an Admin API key will not work.